A product designer who leads a team at an education startup is curious what kinds of things colleagues are creating in Claude. She does not want only a total count; she wants yesterday's output sorted by file format.

Get Artifact Activity, an analytics endpoint in the Claude API's beta Organization API, provides that view:

```
GET /v1/organizations/analytics/artifacts
```

It returns artifact-creation activity for a given day, broken out by MIME type. A MIME type is the standard label for a content format, so the breakdown separates the artifacts her colleagues made according to their format. Because the endpoint covers a given day, the designer's question about yesterday maps onto a single request, and the grouping by MIME type gives her the split by format she asked for.